**What does AEO stand for in Webflow, and what does it have to do with getting leads?**

AEO is short for Answer Engine Optimization. Webflow includes AEO visibility as one of three built-in tools for driving conversion, with analytics and conversion optimization as the other two. On the Claude Marketplace, Webflow's listing ties all three to one practical outcome: they show you which pages to fix in order to turn more visitors into leads. That outcome is the listing's stated benefit for these features.